**Q: Can the bootstrap endpoint point individual Claude for Office users at different gateways or regions? We run a mix of Vertex and Bedrock formats.**

It can. The bootstrap response, the per-user JSON from your admin-hosted endpoint, accepts any of the manifest's cloud config keys, such as `gateway_url`, `gateway_token`, `aws_role_arn` and `gcp_region`. Names and meanings match the manifest, and the values apply per user.

The two formats differ in what else they need. If you return `gateway_api_format: "vertex"`, also return `gcp_project_id` and `gcp_region`, or set them at a lower layer (the manifest or extension attrs). The add-in uses both as path segments in the Vertex `:rawPredict` URL that it constructs. The `"bedrock"` format needs no extra keys.